Vapi MCP gives Claude two ways to work with phone calls on Vapi, the voice AI agent platform. Claude can start outbound calls from the user's agents. It can also review calls by listing them and reading their transcripts, summaries and outcomes to see what happened. The connector's call tools include `create_call`, `get_call` and `list_calls`.